A caller who wants details about a chat attachment, such as its filename or size, but has no need for the bytes themselves, can get them from the Claude Compliance API without a download. The request for this is GET `/v1/compliance/apps/chats/files/{claude_file_id}`, which covers files referenced in chat messages. Because its answer carries no file content, obtaining the actual bytes takes a call to the sibling `/content` endpoint.